**Questions to Settle Before Adding Fundraise Up for Donors**

*Does the plugin cover what you want to do?* Fundraise Up for Donors, which appears in the Claude marketplace under the line "Give to a nonprofit without leaving the conversation," connects an AI assistant to nonprofits. The access it gives is to organizations on the Fundraise Up platform, so the plugin fits when you want to give to a nonprofit on that platform.

*Which tools would you be adding?* The listing names seven, shown here in alphabetical order:

1. `confirm_donation_session`
2. `create_donation_session`
3. `get_campaigns`
4. `get_donation_session_status`
5. `get_organizations`
6. `search_campaigns_by_intent`
7. `update_donation_session`

*Do you trust the developer?* The listing makes trust the condition for use: "Only use plugins from developers you trust." It gives two reasons. First, Anthropic does not control which tools developers make available. Second, Anthropic cannot verify that those tools will work as intended or that they won't change.

*Can you count on the tool list staying the same?* Not on Anthropic's word. The seven names above are the ones shown on the listing, and the warning says that Anthropic cannot verify that a developer's tools won't change.

If the purpose fits and you trust the developer, the listing page offers an "Add to Claude" link, which opens in a new tab.